`.Value` holds the concrete event object on a Claude Managed Agents session event (beta) in the C# SDK. The types found there are identical whether the event arrived on the live stream or came from the paginated history. A history item can therefore be matched against a type such as `BetaManagedAgentsUserCustomToolResultEvent`, just as a streamed event can:

```csharp
HashSet<string> closed = [];
await foreach (var item in (await client.Beta.Sessions.Events.List(session.ID)).Paginate())
{
    if (item.Value is BetaManagedAgentsUserCustomToolResultEvent result && result.CustomToolUseID is var id)
        Console.WriteLine(id);
}
```

These event types are in the `Anthropic.Models.Beta.Sessions.Events` namespace.